`claude --safe-mode` starts a Claude Code session with users' mods turned off. Mods are plugins that run code inside Claude Code, so a safe mode session shows whether one the user installed caused a problem.

```bash
claude --safe-mode
```

From Claude Code v2.1.326, mods that count as the organization's own stay on in safe mode, and only users' mods are removed from the picture.